# Reading the headers: how many credentials leave your process?

The Claude API expects one credential for each request. Inspecting outgoing headers shows where older code breaks that rule on API version `2026-10-21`.

## Two credentials on the client

The Python `anthropic` SDK v1 turned `Anthropic(api_key=key, auth_token=token)` into two headers:

```text
X-Api-Key: <key>
Authorization: Bearer <token>
```

Python v2 raises `ValueError` for that call. The v1 release complained, with `TypeError`, only about two of `credentials`, `config` and `profile`. A client now holds one of `api_key`, `auth_token`, `credentials`, `config` or `profile` in Python v2, one of `apiKey`, `authToken`, `credentials`, `config` or `profile` in TypeScript v1, and one of `ApiKey`, `AuthToken` or `ClientOptions.Credentials` in C# v13.

## Two keys by accident

Setting `X-Api-Key` on one request no longer replaces the client's key. In Python, TypeScript, Go and PHP, both keys go out. To use another key for a single request:

- Python: `extra_headers={"Authorization": f"Bearer {other_key}"}`
- TypeScript: ``headers: { Authorization: `Bearer ${otherKey}` }``
- Go: `option.WithAPIKey(otherKey)`
- PHP: `Authorization` set to `"Bearer {$otherKey}"` in `extraHeaders`
- Ruby: `"authorization"` set to `"Bearer #{other_key}"` in `extra_headers:`

## Two credentials on purpose

A gateway may need a token while the API behind it needs a key. In TypeScript v1, keep `authToken` and add the key as a default header:

```typescript
const client = new Anthropic({
  authToken,
  defaultHeaders: { "X-Api-Key": apiKey }
});
```

Python v2 pairs `auth_token` with `X-Api-Key` in `default_headers`. In both cases the gateway must strip `Authorization` before it forwards the request, so that only the key arrives.